A fund accountant has a folder of finished investor statements waiting to go out. They were produced earlier in the week, and she wants someone or something to check them before investors open them.

Statement Auditor, a plugin listed in the Claude marketplace on claude.com, is built for that moment. Its listing describes it in one line: "Audits pre-generated LP statements before distribution." An LP is a limited partner, an investor in the fund, and "pre-generated" means the statements already exist when the audit begins. The plugin's place in her workflow is therefore after the statements are produced and before they are sent.

To get it, she opens the listing at claude.com/marketplace/plugins/statement-auditor and selects Add to Claude.